**Where the MCP caching fields are declared**

Client-side caching in the Model Context Protocol needs two values on a result: a number with a minimum of 0 for the time-to-live, and a scope that is either `"public"` or `"private"`. One standalone TypeScript type built on `Result` holds them together:

```typescript
export interface CacheableResult extends Result {
  ttlMs: number & { readonly minimum: 0 };
  cacheScope: "public" | "private";
}
```

The type's name is `CacheableResult`, and it was defined in SEP-2549, created 2026-04-09. That Final proposal does not track revisions made to the protocol afterward.